Booking Square sales and payouts from Claude, and then comparing Square's totals with what was booked (a tie-out), are the tasks behind seven tool names. Payouts appear in `square_list_payouts`, `square_get_payout_breakdown` and `square_book_payout`; the tie-out appears in `square_tie_out`; and period summaries can be found in `square_propose_period_summary`, `square_book_period_summary` and `square_reverse_period_summary`. All seven belong to NumbersGame MCP Square, the plugin for accounting firms that is also called Numbers Game – Square.